Design and Slides are features for making designs and slide decks with Claude. Both are now generally available in Claude Desktop on third-party (3P), according to Anthropic's Claude changelog. The general availability described there is tied to that setting, Claude Desktop on 3P, where "3P" is short for third-party.